Showing a reader both the quote and its whereabouts takes one common field and one type-specific set of fields in the Claude API C# SDK. Character ranges come from `StartCharIndex` and `EndCharIndex` on `CitationCharLocation`, and page ranges from `StartPageNumber` and `EndPageNumber` on `CitationPageLocation`. Block ranges use `StartBlockIndex` and `EndBlockIndex` on `CitationContentBlockLocation`, while `CitationsSearchResultLocation` offers `Source`. On all four types, the quote itself is `CitedText`.

```csharp
switch (citation.Value)
{
    case CitationPageLocation p:
        Console.WriteLine($"{p.CitedText} (pages {p.StartPageNumber}-{p.EndPageNumber})");
        break;
    case CitationsSearchResultLocation s:
        Console.WriteLine($"{s.CitedText} ({s.Source})");
        break;
}
```